`ZOOM_APP_REDIRECT_URI` and `SESSION_SECRET` are two of the environment variables for an in-meeting Zoom App, as listed by the in-meeting apps guide in the partner-built Zoom plugin (anthropics/knowledge-work-plugins). The value of `ZOOM_APP_REDIRECT_URI` is the app's server URL with `/auth` added. `SESSION_SECRET` holds a random string that is used for cookie signing.